Sandboxes for a parking-permit chatbot began failing their startup checks once the team routed them through an outbound proxy. The cluster runs node-level DNS on every node.

That DNS is a known cause. With the egress gateway of self-hosted Claude Managed Agents, the proxy between sandboxes and the internet, sandboxes that can reach node-level DNS fail those checks. Three cases call for cluster preparation before a Kubernetes install:

* With node-level DNS, turn it off on sandbox nodes.
* On Azure Kubernetes Service (AKS), meet the AKS requirements for `gateway` mode.
* If your own network policies allow cluster DNS, exclude sandboxes from those policies.

The team turns node-level DNS off on its sandbox nodes and reviews its policies. Install commands run from the top directory of the installed release's archive, with OpenSSL 3.0 or later.